**Briefing for IT and procurement: Netlify Enterprise**

*What it is.* Netlify Enterprise is a deployment platform offered on the Claude Marketplace, where it is marked "Powered by Claude". Its listing describes Netlify as a unified, secure platform on which apps are built and deployed. The capabilities below are the listing's own claims.

*Governance.* Four items are named under security and governance:

- SSO (single sign-on), which lets people use one login across systems.
- Role-based access, in which permissions follow a person's role.
- Audit logs, which are records of activity.
- Enterprise-grade security.

The stated purpose of these controls is that AI-built projects meet the same bar as everything else the organization ships.

*Support.* For teams moving from prototype to production at scale, the listing offers enterprise support and SLAs (service-level agreements, which are commitments about the level of service). The three elements it names are dedicated support, uptime guarantees and expert onboarding.

*Purchasing.* Netlify Enterprise is available through the Claude Marketplace. An organization that already has an Anthropic commitment can apply that commitment to this purchase. The option is conditional on the commitment existing, so a buyer's first step is to establish whether the organization has one. The listing invites organizations to make contact in order to find the right path for them.